The code execution tool, which lets Claude run Bash commands and edit files in a sandbox, has stable status on four platforms:

- Claude API
- Claude Platform on AWS
- Claude Models on Google Cloud (Anthropic managed)
- Microsoft Foundry (hosted on Anthropic)

One model has its own platform statement. For Claude Mythos Preview, code execution is supported on the Claude API and Microsoft Foundry.